On a ferry operator's whiteboard is a list of savings experiments for its Claude-powered booking assistant: new model, lower effort, shorter prompt, and, at the bottom, "try reusing the repeated timetable text." The team has a scored test to guard quality.

That last item belongs at the top, and it is not an experiment. In an eval-driven cost-reduction search, Step 0 is the health of prompt caching. Caching is configuration rather than a lever to search, and its health gates the accuracy of every later cost measurement. Its dominant failure mode is silent invalidation, so nothing announces that it broke.

The team first confirms that cache breakpoints are set, that the cached prefix has no dynamic content, and that Claude API responses show nonzero `cache_read_input_tokens`. They then repeat this check after every lever change, including each model or effort decision.